**`strict` on function definitions has no effect with Claude via the OpenAI SDK**

`strict`, as a function calling parameter, is ignored when an official OpenAI SDK calls Claude through the Claude API's OpenAI SDK compatibility layer. Setting it therefore gives no guarantee that the tool use JSON follows the schema supplied with the function. Schema enforcement is available on the native Claude API, through its structured outputs feature.